The Anthropic Privacy Center's Consumers collection addresses data retention and model training for the Claude Free, Pro and Max plans. Retention, meaning how long data is kept, is the subject of "How long do you store my data?" Training has two articles: "How Do You Use Personal Data in Model Training?" and "Is my data used for model training?" All three are published at privacy.claude.com.